**Would `max_tokens: 500` on the advisor tool get me short advice? I figure 500 tokens of text is plenty.**

That value is below the floor. The `max_tokens` parameter on the Messages API advisor tool (beta header `advisor-tool-2026-03-01`) is an integer with a minimum of 1024. It also measures more than the advice text: it caps the advisor model's total output for each call, thinking and text added together.

```json
{
  "type": "advisor_20260301",
  "name": "advisor",
  "model": "claude-opus-5-6",
  "max_tokens": 2048
}
```

Leave it out and the limit is the advisor model's own output cap. The setting lives on the tool definition, apart from the `max_tokens` at the top level of the request. Managed Agents offers no `max_tokens` option for its advisor.